Audit rows in a veterinary clinic's scheduling tool show curly braces where a single word should be. The code saves an agent on Claude Managed Agents, reads the reasoning level from the reply, and writes it straight into a text column.

Input and output shapes differ here. The `effort` setting in the `model` object can be sent in two forms, a level string or an object:

```json
{"id": "claude-opus-5-6", "effort": "high"}
```

```json
{"id": "claude-opus-5-6", "effort": {"type": "high"}}
```

Whichever one is sent, the agent create or update response echoes `effort` in object form, as `{"type": "high"}`. The logging code should read the `type` key to get the level name, which is one of `low`, `medium`, `high`, `xhigh` or `max`.

The same response also fills in omitted `model` fields with their defaults, so it may hold more than was submitted.